**Choosing a `/claude-api` subcommand when a Claude API workload seems slow**

The `/claude-api` skill offers several subcommands that border on latency work. Which one fits depends on who is waiting and on what remains open to change.

*Does anyone wait on the result?* If the traffic runs with no person or process waiting for each answer, latency optimization is the wrong tool. Look at the `cost-optimize` subcommand and at Batch Processing, which suit that kind of workload.

*Is the prompt text itself the thing to change?* Use `prompt-audit`. Its pattern tables and its keep list are the reference for spotting instructions that are dated, that repeat, or that contradict one another.

*Are the model and effort already decided, with wording the remaining variable?* Run `/claude-api hillclimb` with the goal "Cut latency". It tries alternative wordings and checks them against the project's eval, meaning the test set that scores output quality. A runnable eval is a precondition, so a project that lacks one starts with `/claude-api build-eval`.

*Does the code alter the conversation between calls?* When a loop edits, trims or reorders earlier messages, `system` or `tools` from one Claude API call to the next, the matching subcommand is `/claude-api preserved-thinking-migration`.

| Situation | Where to go |
|---|---|
| Nobody waits on the traffic | `cost-optimize`, Batch Processing |
| Prompt may hold dated, repeated or conflicting instructions | `prompt-audit` |
| Model and effort settled, wording open | `/claude-api hillclimb`, goal "Cut latency" |
| No runnable eval | `/claude-api build-eval` |
| Earlier turns, `system` or `tools` change between calls | `/claude-api preserved-thinking-migration` |